# How to Hand Off Your Cases as a Departing Clinic Student

Students who leave a law school clinic through graduation or withdrawal can run `/semester-handoff` on their own cases. The skill is part of the legal-clinic plugin in Anthropic's claude-for-legal repository and writes a memo telling the next student what they need to know about each case.

1. **Know where the memo's data comes from.** The pending-deadlines section is fed by `/deadlines`, and the communications history summary is fed by `/client-comms-log`. The memo keeps only a three-line summary of communications, and the incoming student reads the full log.

2. **Run the skill.** Its optional arguments select a semester, which defaults to the current one, or a single case:

```
[--semester=YYYY-term (default: current)] [--case=[case_id] (for a single case)]
```

3. **Check how your clinic's supervision style marks the memo.** With configurable flags, the memo bears the line "CHECK WITH [PROFESSOR] BEFORE RELYING". The professor's review is informal in that style, and checking in is the student's responsibility. With lighter-touch supervision, the memo bears the standard AI-assisted label and the professor reviews it through the clinic's existing structure. A clinic with a formal review queue holds the memo for approval before release.

4. **Talk to the incoming student where feasible.** The skill describes its written memo as the record and says plainly that it does not replace a conversation. Facts go into the memo. Judgment and relationship context, which the memo can't capture, pass between students when they speak directly.